When Claude Code runs non-interactively, for example when it is started with the `-p` flag, it does not start a turn on its own during idle time to ask about slow background tasks. A due review of running subagents or background shell commands reaches Claude only once the next turn finishes with that work still in progress. Interactive sessions can use this route too, alongside delivery while idle. The mechanism is turn-end delivery of `/goal` check-ins, which require Claude Code v2.1.234 or later.